**How to assemble the request that follows a tool call**

When Claude responds with a `tool_use` block, it is asking your application to run a tool. These steps build the next Claude API request.

1. **Decode the input before reading it.** If you hold the tool input as serialized JSON, run it through `json.loads()` in Python or `JSON.parse()` in JavaScript. Escaping varies across Claude model versions, so never search or compare the serialized text.

   ```python
   import json

   args = json.loads(serialized_input)
   if args["city"] == "Zürich":
       print("match")
   ```

2. **Run the tool and collect its output.** Put that output, and nothing of your own direction, into a `tool_result` block. For an order lookup, the block holds the order record.

3. **Add the assistant message to the history untouched.** Include all of it, with any `thinking` or `redacted_thinking` blocks as they arrived. Returning the complete, unedited message is also the fix for the 400 error stating that those blocks "in the latest assistant message cannot be modified".

4. **Append the results.** After the assistant message, supply one `tool_result` for every `tool_use` block, and place the `tool_result` blocks ahead of any text.

5. **Deliver your instructions separately.** Guidance such as "Reply with the delivery date only" goes in a `user` turn following the `tool_result` block. Where the model supports it, a mid-conversation system message serves the same purpose. Keeping guidance out of the result prevents Claude from flagging it as prompt injection.

Step 5 has an exception. If a server tool is still waiting to run and the previous `stop_reason` was `tool_use`, the user message must contain the `tool_result` blocks alone.